**Sample prompts for Ironclad Contracts?**

The Claude marketplace listing for Ironclad Contracts offers two. One asks about timing: "which MSAs are expiring in the next 90 days". The other asks about contract terms: "show me vendor agreements with termination for convenience clauses". Both are written as everyday requests, which is how Ironclad's MCP server lets Claude search a user's contract repository and workflows. The first narrows contracts by agreement type and an expiry window, while the second narrows them by agreement type and a specific clause. Ironclad says questions like these return the right contracts and answers instantly, and results are automatically scoped to the permissions of the user who asks.